# Troubleshooting: `claude plugin validate` complains about a Claude Code plugin manifest

**`Plugin name "<name>" is reserved: it passes as one of Anthropic's own`**

This is an error about the `name` in `plugin.json`. Three patterns cause it: a prefix of `claude-`, `anthropic-`, `anthropics-`, or `cc-plugin-`; a name that is exactly `claude`, `anthropic`, `anthropics`, `claude-code`, or `claude-mods`; or `official` placed beside `claude` or `anthropic`, as in `official-claude-tools`. Changing letter case or doubling a separator won't get past it, because case is ignored and repeated separators count as one. Rename the plugin. Claude Code installs and loads it under the reserved name anyway, but `claude plugin init` and `claude plugin tag` refuse that name.

**`Plugin name "<name>" reads as one of Anthropic's own`**

Only a warning. The name contains `claude`, `anthropic`, or `anthropics` as a whole word somewhere the error patterns don't cover, as `mcp-for-claude` does.

**An unknown-field report for `icon`, `documentationUrl`, `supportUrl`, `privacyPolicyUrl`, or `termsOfServiceUrl`**

These five fields feed the plugin's listing in Anthropic's directory. Check first where they are set. In a marketplace entry, each is reported as unknown, so move them to `plugin.json`. If they are already there, check the Claude Code version: releases before v2.1.281 print an `Unknown field` warning per field, which makes a `--strict` run fail, while v2.1.281 and later don't report them as unknown.

**An entry in the `commands` object map fails validation**

Each entry needs exactly one of `source` (a path to the command's Markdown file, relative to the plugin root) or `content` (the command body as inline Markdown). Both together fail, and so does neither. This form is valid:

```json
{
  "commands": {
    "status": { "source": "./commands/status.md", "argumentHint": "[env]" },
    "about": { "content": "Explain what this plugin provides." }
  }
}
```